**Finding the prompt and the reply in a flagged item**

Arjun fetched a flagged message and is scrolling through the JSON. He sees IDs and dates at the top, but he wants the actual prompt and the answer.

In a response from Get Review Item, the beta Compliance API endpoint at `GET /v1/compliance/review/items/{item_id}`, those sit under `details`. For a message, `details` has `"type": "message"` and holds `content`, `content_unavailable_reason`, `message_id` and `model`. When `content` is set, it has `"type": "create_message"` and carries the stored `request` and `response`, so Arjun reads `details.content.request` and `details.content.response`.

Both leave out thinking blocks and unpublished fields, and `response` is null when none was stored. If `content` itself is null, `content_unavailable_reason` explains why: `not_captured` means no copy was stored, and `stored_copy_unavailable` means a stored copy can't be returned. New types can appear, so his parser should accept unknown ones.